**Matching a user's intent to a tool response (Claude Agent SDK)**

A user who sees one of Claude's tool requests may want more than yes or no, and the Claude Agent SDK has a response for six intents. Full agreement maps to approve. Wanting paths sanitized or constraints added first maps to approve with changes. Not wanting to be asked again calls for echoing back a suggested permission rule, known as approve and remember. A refusal with a reason is reject, and a refusal with a different idea is suggest alternative. A completely new instruction, sent through streaming input, is redirect entirely.